The ZDR eligibility list is Anthropic's list for matching end customers against its zero data retention criteria on Claude Platform, and it is versioned. Anthropic can add companies or remove them, and every such change is a new version. To look for one, repeat the first request of the API download procedure and compare the ID with the one you hold. A different ID means you should download the new file and use it for end customers you haven't marked yet.